# Recipe: choosing the recovery step after a message thread 404 (Python)

With message threads (beta), the Claude Messages API stores a conversation temporarily and accepts *continue* requests that carry only new messages. When it cannot continue a thread, it answers 404 with `error.details.error_code` set to `"thread_not_found"` and gives no explanation. The thread may have expired, the previous turn may not have been stored, or the new messages may add something the stored conversation cannot take, such as a first image. The client does not need to know which one applies.

This plain Python function builds the follow-up request body. `base` holds fields such as `model` and `max_tokens`, and `history` is the application's full copy of the conversation.

```python
def recovery_body(error_body, just_replayed, base, history, system, tools):
    details = error_body.get("error", {}).get("details") or {}
    if details.get("error_code") != "thread_not_found":
        return None  # not a missing thread; report the error

    body = {**base, "messages": history, "system": system, "tools": tools}
    if not just_replayed:
        body["thread"] = {"type": "create"}
    return body
```

The function has three outcomes.

1. **A different error.** The status code alone proves little, because an unknown model also yields a 404. Reading `error_code` first keeps such a failure out of the thread recovery logic.
2. **A replay.** The full history goes out in a new create request with `system` and `tools`, under the beta header `message-threads-2026-08-12`. Later turns continue from the `id` of its response.
3. **No thread.** The caller sets `just_replayed` when the failed continue request directly followed a replay. The API may then be unable to store the conversation, as can happen with a very large one, so the body leaves out `thread`.